**`enabled` and `disabled` under `advisor` and `subagents`**

`advisor` and `subagents`, two settings under `multiagent.multiagent_20261001` on the Anthropic Terraform provider's `anthropic_beta_agent` resource, are each set through a nested block named `enabled` or `disabled`. Both blocks are optional. `advisor` governs whether the session's primary thread can consult an advisor model, and `subagents` governs whether the agent can spawn session threads. The `disabled` blocks have no attributes.

```terraform
multiagent = {
  multiagent_20261001 = {
    advisor   = { disabled = {} }
    subagents = { enabled = {} }
  }
}
```